Environments in Claude Managed Agents carry configuration for cloud and networking. They come with management endpoints and have a reuse model. A related topic is cloud containers, which have a runtime, an image configuration, and settings for network and storage. In the minimal end-to-end flow of Claude Managed Agents, the environment is the second step, after the agent and ahead of the session.